# Troubleshooting: no `delete` for organization users or workspaces

**Applies to:** the Anthropic Python SDK, resources `client.organization.users` and `client.organization.workspaces`.

**Symptom.** You are looking for `client.organization.users.delete` or `client.organization.workspaces.delete`, and neither is among the methods of its resource.

**Cause.** These two resources use other verbs. A user is removed, and a workspace is archived.

**Fix for a user.** Call `remove`, which issues DELETE /v1/organizations/users/{user_id} and hands back a `UserRemoveResponse`:

```python
response = client.organization.users.remove(user_id)
```

**Fix for a workspace.** Call `archive`. The HTTP method is POST, the path is /v1/organizations/workspaces/{workspace_id}/archive, and the return value is the `Workspace` itself:

```python
workspace = client.organization.workspaces.archive(workspace_id)
```

**Related symptom: no `create` for users.** The users resource has four methods: `retrieve`, `update`, `list` and `remove`. `retrieve(user_id)` is a GET and `update(user_id, **params)` is a POST on /v1/organizations/users/{user_id}, each producing an `OrganizationUser`. `list(**params)` reads /v1/organizations/users and gives a `SyncPage[OrganizationUser]`.

Workspaces do have a `create(**params)` method, which posts to /v1/organizations/workspaces. It returns a `Workspace`, as do `retrieve(workspace_id)` and `update(workspace_id, **params)`, a GET and a POST on /v1/organizations/workspaces/{workspace_id}. `list(**params)` completes the set with a `SyncPage[Workspace]` from GET /v1/organizations/workspaces.